Gaps is a heading in the `STACK.md` template of Anthropic's On-Call Kit (anthropics/oncall-kit) under which any unbound capability is listed, together with what degrades without it. An unbound capability is one with no tool connected. The template's example concerns the pager:

```
- {{e.g. no `pager` connected → paging routine skipped; page-severity
  incidents fall back to @-mentioning {{@escalation}} per ONCALL.md}}
```

Here `{{@escalation}}` is the placeholder for the escalation contact.